A lawyer for a regional bakery chain has inherited a dispute with a flour supplier, and two letters from her predecessor already sit in the matter file. She has not decided how hard the next letter should push or whose name belongs at the bottom. When she runs `/demand-draft` from the litigation-legal plugin in Anthropic's claude-for-legal repository, the skill has Claude confirm both points with her. The tone can be measured, assertive or aggressive, a choice that depends on the relationship, the amount, and whether litigation is likely. The signer can be the user herself, the client, the GC (general counsel), or instructed solicitor/counsel. The skill's instruction is "Don't assume." Claude is also told to read any prior demand correspondence in the matter file, such as her predecessor's two letters, because it establishes the register.